# Worked example: what a Claude Code bundle contains

A developer runs `claude --cloud` in a full clone that has no git remote. Feature-flag fetching is on, so Claude Code packages the local repository as a bundle and uploads it for the cloud session. The working tree holds these changes:

| File | State | macOS, Linux, WSL | Native Windows |
| :- | :- | :- | :- |
| `src/auth/login.ts` | Tracked, edited, uncommitted | Edit uploaded | Edit uploaded |
| `notes.md` | Untracked | Not included | Not included |
| `.env` | Tracked, edited, uncommitted | Edit excluded; committed version used | Edit uploaded as is |

The repository's history across all branches travels with these changes. Running `git add notes.md` beforehand would make that file visible to the session.

On macOS, Linux, and WSL, a `Left on this machine:` notice names `.env`. The same exclusion covers uncommitted changes to some other credential and key files, such as `*.tfvars`, `id_rsa`, and `*.pem`, and to files that a git filter such as Git LFS manages. If an excluded file has no committed version, the session starts without it. On native Windows the `.env` edit would go up, so the developer stashes that file before starting the session.

**If the repository were larger.** The directory has to be a git repository with at least one commit, and the bundle has to be under 100 MB. Past that size, Claude Code tries bundling only the current branch, then a single squashed snapshot of the working tree. It fails if the snapshot is still too large.

**If it were a partial clone.** On macOS, Linux, and WSL, a clone made with `git clone --filter` uploads as a working-tree snapshot without history, provided the clone holds every tracked file locally.